A utilization review nurse at a health plan has been evaluating Anthropic's Claude for Healthcare plugin on a test system. She wants to know which folder on her laptop holds whatever the plugin saves as it works.

The answer is in the plugin's conventions file, `plugins/healthcare/CLAUDE.md`, in the GitHub repository anthropics/healthcare. It says that the plugin's skills (task packages such as `skills/prior-auth`) and the MCP servers bundled with it write local data to this path:

```
~/.claude/data/healthcare/<component-name>/
```

The last part of the path is a placeholder, so each component has its own subfolder under `~/.claude/data/healthcare`. That parent folder is the default, and the environment variable `$CLAUDE_HEALTHCARE_DATA` overrides it. If the variable is unset on her laptop, she opens `~/.claude/data/healthcare` and looks in the subfolders. The plugin's README describes it as experimental and not validated for clinical use.